`CLAUDE_CODE_STOP_HOOK_BLOCK_CAP` raises the limit on how many consecutive times a `Stop` hook may block in Claude Code. A `Stop` hook is a user-defined command that can keep Claude working instead of ending its turn. Without a raised cap, Claude Code overrides the hook once it blocks eight times in a row with no tool call from Claude in between. The higher cap is meant for hooks that legitimately need more than eight iterations to converge.